**Q: I use Claude Code straight from Anthropic, with no cloud provider in between. What are the steps to apply for the Cyber Verification Program?**

Anyone who uses Claude, Claude Code, or the Claude API directly through Anthropic applies to the Cyber Verification Program (CVP) with an Anthropic account:

1. Sign in to the Verification Portal at portal.anthropic.com/programs. If you have no Anthropic account yet, create one and set up billing.
2. Choose "Cyber Verification Program" from the list of programs.
3. Click "Apply" and complete the application.
4. Accept the terms and submit.

If you're applying for an organization, the application must come from an Owner or Primary Owner (Claude accounts) or an Admin (Claude Console accounts), and each organization submits only one.